A client that downloads Zoom recordings over the REST API should follow redirects and keep its auth headers, and the downloads themselves should be set off by webhook events. This advice answers forum questions about recordings, including how `download_url` is authenticated. It comes from the "Recordings + Transcripts" answer pattern in the rest-api skill of the partner-built Zoom plugin for Claude.